The test login is running, but nobody ever asked the developer of a tide-and-surf report writer to choose a username, and she wonders how to get to the session she started from her terminal. On a self-hosted Claude Managed Agents Compose stack restarted with the mock sign-in provider, a demo administrator is ready to use.

1. On the same machine that runs the stack, she opens `http://127.0.0.1:8400/` in a browser.
2. She clicks **Continue with SSO**.
3. She picks **alice**, the demo administrator.
4. In the sidebar she selects **Sessions**, and then her session.

The page refreshes its content as the agent works, and she can message the agent from there. Her surf reports use made-up input, because the mock provider is for throwaway data only: it grants an administrator's token to anyone who reaches it.